Two different tokens are in play when an app uses the React Native wrapper for the Zoom Meeting SDK, and they go to two different calls. The `initSDK` call receives the first as `jwtToken`, while the `startMeeting` call receives the second as `zoomAccessToken`. This pairing is documented in the auth and token model of the Zoom plugin for Claude, which lives at `partner-built/zoom-plugin` in the GitHub repository `anthropics/knowledge-work-plugins`.